Transcript Claims is the appendix group in the S&P Global plugin's earnings-preview-beta report template that backs up statements made on earnings calls. An entry there gives the quoted excerpt, names the quarter's earnings call transcript together with its `key_dev_id`, and ends with the speaker's name and title. The value column for such an entry reads N/A. The citation line has this form:

```html
<span class="src-label">Source:</span> <span class="transcript-ref">[Q# FY#### Earnings Call Transcript]</span> (key_dev_id: [ID]) — [Speaker Name], [Title]
```